**Which part does which job in the course's MCP chatbot**

Three jobs are divided among three parts in the command-line chatbot that learners build in Claude Academy's "Claude with Amazon Bedrock" course. Talking with the user and running the chat interface falls to the Model Context Protocol (MCP) client. Supplying the tools that operate on documents is the work of the MCP server. Holding files of various types in memory is the role of the third component, document storage.